`/ip-legal:invention-intake`, a skill in the ip-legal plugin of Anthropic's claude-for-legal repository, uses the 🟡 category "Clock is running" on its bar-date screen for an invention publicly disclosed within the last 12 months. In that situation the US one-year clock is running and foreign rights may already be lost. The skill treats the case as urgent and says to confirm the disclosure date and route to filing immediately.